**I assumed Claude looks up my Xero currency and year end again at every step of a month-end close. Does it?**

No. The month-end-prep skill in Anthropic's Small Business plugin has a Xero reconciliation reference, and it tells Claude to read the organisation's base currency, country and financial year end once, at the start of the close. That read is also conditional: Claude makes it only if the business context does not already carry those details. The values come from `get_organisation_info` (currency and country) and `get_organisation_financial_year` (year end), and they are then used through the close for amount formatting, thresholds and the decision on whether to offer `/tax-prep`.